`CLAUDE_CODE_ATTRIBUTION_PROJECT` is an environment variable that Claude Code reads from the launch environment only, meaning the environment you start Claude Code from. In the `env` key of a settings file it is ignored, and that holds for user, project, local, and managed files alike. This requires Claude Code v2.1.305 or later. A settings file can name a Project through the `attributionProject` key instead.